Picture a Java service that starts Claude Managed Agents (beta) sessions overnight with no person at the screen. Its event-streaming loop sees that a tool call has paused for approval. The correct answer in that situation is `deny`, since nobody is watching. Writing the loop so that it returns `allow` for all paused calls is never acceptable. Such pauses come from the `auto` permission policy, which the Java SDK supports starting with version 2.63.0.